**Questions and answers on `agent.json` in launch-your-agent**

*Where is this file's role defined?*
The launch-your-agent skill, in the GitHub repository anthropics/launch-your-agent, has a reference file named `interview.md`. It describes turning a brief, iterative interview with a technical founder into a launchable Claude Managed Agents configuration, and it accompanies `cma-primitives.md`, which lists what can be configured.

*Which part of the architecture does `agent.json` represent?*
It represents the brain, meaning the model plus its harness, and it feeds the Agent, Tools and Skills cards on the skill's overview page. The other two parts have their own files. The hands, covering packages and networking, go into `environment.json` and the Environment card. The session, which is each run started by the founder, a cron or the founder's app, goes into `LAUNCH.md` / `deployment.json` and the Deployment card.

*What is sent when the agent is created?*
`POST /v1/agents` creates the agent with its name, model and system prompt. Tools and their permission policies in `tools[]` are part of that call, as are the entries in `skills[]`, whether document skills (xlsx, docx, pptx, pdf) or custom ones.

*What happens on an update?*
Agents are versioned, and each update produces a new version.

*How does the agent act inside the founder's product?*
It uses a custom tool, declared in `tools[]` with `type: custom` at agent creation. The tool's result is returned in a `user.custom_tool_result` event.

*Does every build include several agents?*
No. A coordinator plus roster is expressed as `multiagent` in the same create call, but the skill adds that field to `agent.json` only when it is earned.